**Organization settings > Claude Ship** (https://claude.ai/admin-settings/claude-ship#code-review) is where an Owner or Claude Ship admin looks when a test pull request gets no **Claude Code Review** check run during setup of Claude Code's Code Review. Two things need confirming there: the switch under **Review** is on, and the repository appears under **Repositories**. The admin should also verify that the Claude GitHub App has access to the repository.